A handler that reads `preferred_username` from an unverified token and serves config on that basis is effectively an open endpoint. The claude-for-msft-365-install plugin gives this warning for bootstrap handlers, the services that deliver per-user settings to the Claude for Office add-in. Avoiding it takes three steps on the incoming Entra token: verify its signature against Microsoft's JWKS keys, check `aud` (audience) and `iss` (issuer) exactly, and look the user up by `oid`, the stable object ID. Together these make up JWT validation, which the plugin treats as the handler's security boundary.